Captured local session content that is stored for 30 days, in results containing nothing from Claude Science, Claude in Chrome, Claude for Microsoft 365 or the Google add-ins, reflects one organization-level condition. Under it, the Compliance API path `/v1/compliance/apps/sessions/local` (sessions on users' machines) returns Cowork and Claude Code sessions only. The condition is that the Claude Enterprise organization has HIPAA readiness enabled.